A consolidated household view, spanning accounts and entities and taking in public as well as private investments, is something Claude can provide through the Addepar MCP connector, according to its Claude marketplace listing. The listing credits this to Addepar's grasp of the ownership structures and relationships that link a client's complete portfolio, and it contrasts Addepar with tools that analyze accounts in isolation.